A small agency sells a contract-drafting agent to its clients, and the founder, Tomás, wants to pass the model costs along on each monthly invoice. His developer noticed that every run in the Claude Agent SDK ends with a dollar figure and proposed copying that number straight onto the bill.

That number should stay off the invoice. In the Claude Agent SDK, for both TypeScript and Python, the `total_cost_usd` and `costUSD` fields are client-side estimates and are not authoritative billing data. They are intended for development insight and approximate budgeting, such as spotting which workflow is expensive or roughly sizing next quarter's spend. Anthropic's guidance is not to bill end users or trigger financial decisions from these fields. Tomás can keep them on an internal chart, and he should take the amounts he charges clients from authoritative billing for his organization.